At 3 a.m. on Sundays, a bike-rental company's agent tidies up maintenance logs, and some runs stop partway to wait for a go-ahead. Tired of this, the developer drafts a TypeScript loop that says yes to every pause.

That shortcut is the wrong fix. The agent runs on Claude Managed Agents (beta) with the `auto` permission policy, set in its toolset as `permission_policy: { type: "auto" }`. Under this policy a tool call can pause for approval, and the application's event-streaming loop, the code that reads the session's events, is what answers it.

Two rules govern the answer. When nobody is watching the run, the loop should answer `deny`. And `allow` should never be given to every paused call. For the unattended Sunday job, the developer rewrites the loop so that each paused call receives `deny`.